The `content-creation` skill in Anthropic's marketing plugin divides an email newsletter into six elements. The subject line stays under 50 characters and creates curiosity or states clear value. Preview text complements the subject line without repeating it. A header or hero serves as the visual anchor with a one-line value statement. The body has 2-3 scannable content blocks, each with a bold intro sentence. One primary call to action gives a single clear action, and the footer holds the unsubscribe link, company info and social links.